**Suppose I already modified a message mid-conversation on Claude Mythos 5.1. Is every thinking block from now on tainted too, including new ones?**

New thinking isn't affected. Claude Mythos 5.1 has preserved thinking, so the prefix check compares each returned thinking block with the `system`, `tools`, and messages ahead of it. A change invalidates only the blocks that already existed after the point you changed. Blocks located before the edit never had that message in their prefix, so they remain valid. Thinking that Claude generates after the edit is valid as well. The invalid set is limited to the stretch between your edit and the end of the conversation as it stood when you made it.